**`{"type": "auto"}` still needs an approval branch**

`{"type": "auto"}` is a Claude Managed Agents permission policy, set on an agent's tools as in `"default_config": {"permission_policy": {"type": "auto"}}`. It carries no guarantee that every tool call runs without the client. When `auto` reaches no determination for a call, the tool event arrives with `evaluated_permission` set to `"ask"` and the call waits for a decision, exactly as a call under the `always_ask` policy does. A client for such an agent therefore keeps its code for sending `user.tool_confirmation`, and answers `deny` when nobody is watching the run.